**Q: We finished setting up our Claude for Government organization weeks ago and the banner disappeared. Today "A few steps remain before your team can use Claude" is back. I thought it was a one-time thing. Is this a bug?**

No, the banner is designed to return. In the Claude for Government organization admin portal, the setup banner goes away once every required item is complete, and it reappears on its own if a required item later becomes incomplete. A spend cap that is set too low is one example of a cause. Click **Resume setup** in the banner to open the organization setup wizard, which shows which items are done and which are waiting on someone else.